An IT manager at a regional insurer maintains a decades-old system written in a language that few new hires know. He has assumed AI coding tools serve only teams working in modern, popular languages.

Trend 5 of Anthropic's 2026 Agentic Coding Trends Report, "Agentic coding expands to new surfaces and users," predicts otherwise for 2026. Under the heading "Language barriers disappear," it forecasts that support will expand to less-common and legacy languages such as COBOL and Fortran, as well as domain-specific languages. The report names two effects. Legacy systems like his become maintainable with agentic coding, and adoption barriers fall for specialized use cases. It places this within a wider move into contexts that traditional development tools could not reach.